An ID beginning with `apc_` identifies a Claude Tag Bundle credential and appears in a response's `id` field, alongside `bundle_id` for the Bundle. Whether the credential is read-only shows in the Boolean `read_only`. The times it was added, last changed and last used arrive as RFC 3339 timestamps in `created_at`, `updated_at` and `last_used_at`. In the beta Claude Tag API for Claude Enterprise organizations, such an object's `type` is always `bundle_credential`.